Porting code that manages Claude Platform service accounts for Workload Identity Federation from one SDK language to another changes the casing and call style of the accessor. Java and Rust chain method calls: `client.organization().serviceAccounts()` in Java and `client.organization().service_accounts()` in Rust. C# and Go share the capitalized form `client.Organization.ServiceAccounts`. PHP uses arrows, as in `$client->organization->serviceAccounts`, and TypeScript writes `client.organization.serviceAccounts`. Every one of these names reaches the Admin API's service-account endpoints under `/v1/organizations/`.